Attaching a document full of links to your message will not let an agent on Claude Managed Agents (beta) open those links with `web_fetch`. Listing the site under `allowed_domains`, placing the URL elsewhere in the agent's configuration, or writing it into the system prompt fails in the same way. None of these count as the URL appearing in the session. For an address the session has not yet seen, the method that works is sending it in the text of a user message.